**Q: I'm new to giving Claude tools from Python. Is there an official example that checks what Claude sends to my function before I trust it?**

Yes. The Claude Cookbook recipe "Note-saving tool with Pydantic and Anthropic tool use", published April 12, 2024, covers this case. It shows how to create validated tools with Pydantic models for type-safe Claude tool use, working in Python with the Anthropic SDK.

The running example is a client-side tool, meaning one whose function lives in your own code, called `save_note`. It saves a note along with its author and metadata. When Claude calls the tool, the input it supplies is checked against an expected schema expressed as Pydantic models (`Note` and `Author`), and a third model, `SaveNoteResponse`, describes the result.